**Making Claude Code aware that a channel offers a reply tool**

For Claude to answer through a two-way channel, Claude Code must first learn that the server has tools at all. Channels are MCP servers that push events into a session, and they are in research preview. The server's `Server` constructor therefore lists two capabilities: `experimental: { 'claude/channel': {} }`, which registers the notification listener, and `tools: {}`, which enables discovery. A one-way channel leaves the second one out. This TypeScript declares both:

```ts
import { Server } from '@modelcontextprotocol/sdk/server/index.js'

const mcp = new Server(
  { name: 'webhook', version: '0.0.1' },
  { capabilities: { experimental: { 'claude/channel': {} }, tools: {} } },
)
```